**Before I run `/claude-api preserved-thinking-migration` in Claude Code on our team's repo, what will it actually do, and what do I get at the end?**

This subcommand of the `claude-api` skill repairs code that invalidates preserved `thinking` blocks by editing the `system` prompt, `tools`, or messages ahead of them. It proceeds in five steps: Scope, Find, Measure, Fix, and Report. The first four establish whether your Claude API integration is affected, locate the edits, determine which conversations lose blocks, and replace the edits. Report comes last and gives you a summary with three parts: every cause, the change applied for that cause, and the counts from before and after the fixes.